**Self-test: four exercises on organization webhooks**

Organization webhooks (beta, Claude API) send events about your organization to URLs that you register as endpoints. Answer each exercise before reading on.

**1.** An endpoint receives `external_key.failed` and `external_key.recovered`. You send an update with `"enabled_events": ["external_storage.failed"]`. What does it receive now? What if you had sent `[]`?

*Answer:* Only `external_storage.failed`, because the list in an update overwrites the existing list. An empty list is the exception: both key events would remain. The other fields an update can change are `url`, `name`, `description`, and `state`.

**2.** Your organization has 27 endpoints. `GET /v1/organizations/webhooks` returns 20. How do you see the rest?

*Answer:* Twenty is the default page size. Since `has_more` is `true`, repeat the request with `after_id` set to the response's `last_id`. Raising `limit`, which goes up to 100, also works. With zero endpoints, `data` is `[]` and `has_more` is `false`.

**3.** Two deliveries arrive with identical `webhook-id` headers. Did two things happen?

*Answer:* No. That header carries the event's `id`, and Anthropic might deliver one event more than once. Process the first and skip the repeat.

**4.** A DNS change points your endpoint's domain at a private address. What message does Anthropic send you?

*Answer:* None. A URL that resolves to a non-public IP address gets the endpoint disabled, as does a `3xx` redirect response or deliveries that keep failing. Anthropic doesn't tell you about a disabled endpoint, a dropped event, or an event skipped for a disabled endpoint.